Fetching every Claude Tag Bundle with the public beta Anthropic Terraform provider needs no limit at all: omitting the limit, or giving it the value 0, retrieves all items. A cap on how many are fetched is set with the Number argument `max_items`. Together with `betas`, it makes up the full set of two optional arguments accepted by the `anthropic_beta_claude_tag_bundles` data source.

```hcl
data "anthropic_beta_claude_tag_bundles" "example" {
  max_items = 0
}
```